`bearer`, `basic`, `gcp_service_account_key` and `oauth2_jwt_bearer` are the credential types that the Claude Tag API (beta, Claude Enterprise organizations only) can add to a Claude Tag Bundle. A `bearer` credential holds an API key or token sent in an HTTP header, and `basic` holds a username and password. The `gcp_service_account_key` type takes the key file of a Google Cloud service account. The `oauth2_jwt_bearer` type takes a private key for the OAuth 2.0 JSON Web Token (JWT) bearer flow.